**Regional endpoints for Claude on Amazon Bedrock: purpose and price**

*Asked tersely:* What's a regional Bedrock endpoint for, and does it cost more than global?

**Answer:** Regional endpoints on Amazon Bedrock's `bedrock-runtime` endpoint, also labeled CRIS, send traffic through specific geographic regions. Global endpoints, by contrast, route to regions with available capacity. The regional type is the one required for data residency and compliance requirements. As for price, regional endpoints cost 10 percent more than global endpoints on Claude 4.5 and later models outside AWS GovCloud. You choose one through the model ID, using a regional prefix that your model takes, such as `us.`, in place of `global.`.